Keeping a commercial rate readable by the running session while leaving it out of any file in the repository is the aim of one storage route in the Claude for Manufacturing plugin. The technique is already familiar from `.mcp.json`, where a connector setting appears as `${FUSION_MCP_PORT}`, and from how a custom connector gets its credentials. This route is the environment variable. Of the plugin's two routes it is the stricter, and once set it takes precedence.